**First time connecting a Google Cloud project to Anthropic. What's the overall sequence before I dig into details?**

Linking a cloud account in the Verification Portal has three stages, in this order:

1. Identify the cloud account that you want to link.
2. Grant verification access to it.
3. Verify.

The sequence holds for a Google Cloud project, an AWS account, or an Azure subscription. Access is granted before the verify stage, and your cloud can take a minute to apply the setup. If the portal says "Couldn't verify access" while you link, wait a minute and click **Try again**. Until verification succeeds, your attempt is saved only in your browser, so other admins see the account as not linked.